The server behind a moving company's quote calculator rebooted over the weekend. The developer wants a quick programmatic answer to one question: is anything still picking up the agent's tasks?

Queue stats answer it. For a Claude Managed Agents self-hosted environment (beta), the stats report `workers_polling`, and a value of 1 or more confirms that an environment worker, the process that runs tool calls on the server, is connected. In Python, with `environment_id` set to the environment's ID:

```python
import anthropic

client = anthropic.Anthropic()

stats = client.beta.environments.work.stats(environment_id)
print(f"workers_polling={stats.workers_polling}")
```

On the Claude API, run this from your own machine with `ANTHROPIC_API_KEY` set to the Claude API key, not the environment key. That API key stays off the worker host. While no worker is connected, new sessions wait in the queue rather than failing.